A developer had set up her own connection to the team's issue tracker in `claude_desktop_config.json`. After an update it stayed off, and the company's version answered in its place. Her company ran Claude Desktop as a third-party deployment and provided an MCP (Model Context Protocol) server with nearly the same name.

Claude Desktop v6.28899.2 (2026-11-19) changed how such clashes were settled. When a person's MCP server from `claude_desktop_config.json` or an extension had the same or a similar name as the organization's, the organization's server was used in Chat, Cowork and Code. The person's server stayed off, and the app said why.

Renaming the server where it was defined brought it back. She gave hers a clearly different name in `claude_desktop_config.json`.